On a vineyard with patchy rural internet, a small computer in the pump shed follows an irrigation-planning agent and logs what it says. After each network blip the Python client reconnects cleanly, but the log skips from block 4 to block 9.

The live Server-Sent Events (SSE) stream in Claude Managed Agents (beta) has no replay. Whether the drop came from an httpx read timeout or a network blip, the new connection carries only events emitted after it opened, and anything from the gap is lost from the stream. Those events are recovered from the session's history:

```python
stream = client.beta.sessions.events.stream(session_id=session_id)
history = client.beta.sessions.events.list(session_id=session_id)
```

Open the stream first, then fetch the list. Process history ahead of live events and drop repeats by event ID. Skip history entries that have no `processed_at`, since the stream sends them once processed.